# Pane, dialog or toast: choosing how a Claude Code mod gets attention

A Claude Code mod, a plugin that draws in the interface, can open a pane with `$.ui.open` or show a toast notification with `$.ui.toast('Your message')`. The right choice depends on who started the action and how long the content stays.

| Situation | Choice |
| :- | :- |
| The user ran a command or pressed a button | Open a pane. It appears at any terminal width. |
| The mod acts by itself, from a timer or a `turn.start` hook | Expect a pane only at 144 columns or more, or 110 once the user has opened that pane themselves. |
| The mod only needs to say something is available | Show a toast and open no pane. |
| The user must answer and leave | Open a pane with `holdToasts: true`. |
| The pane stays open | Omit `holdToasts`. |

The width rule keeps an unrequested pane from taking over a small screen. A mod learns the outcome from the result: `{ isPlaced: true }` means the pane is showing, while `isPlaced: false` comes with a `reason` string. A waiting pane appears when the terminal is widened or the user opens it.

In the terminal, `holdToasts` lasts while that pane is the one showing, and toasts raised in that time wait for the hold to end. Claude Code's own short-lived notifications and other mods' toasts are held too, which is why a long-lived pane should not set it.

Keep toasts short if the mod also runs in the VS Code extension. Its panel cuts a toast at 500 characters and a status line at 200 characters or two rows. Both sit in one stack directly above the prompt box, joined by panes when the panel is narrow, with one status line per mod. The stack is hidden while a permission request or a dialog shows.